# Compatibility notes: can this stack run a multiagent Managed Agents session?

Multiagent orchestration lets the agent in a Claude Managed Agents session coordinate other agents on complex work. Each agent has an isolated context and can run alongside the others, which helps output quality and may get the job finished sooner. Three properties of your stack determine what you can build.

## Model

Supported models from the 5.x generation are claude-fable-5-2, claude-fable-5-1, claude-fable-5, claude-mythos-5-2, claude-mythos-5-1, claude-mythos-5, claude-opus-5-6, claude-opus-5-5, claude-opus-5, claude-sonnet-5-6, claude-sonnet-5-5, claude-sonnet-5 and claude-haiku-5-5.

From the 4.x generation, the feature supports claude-opus-4-8, claude-opus-4-7, claude-opus-4-6, claude-opus-4-5-20251101, claude-sonnet-4-6 and claude-haiku-4-5-20251001. The model claude-mythos-preview is supported as well.

## Platform

The feature has beta status everywhere it is offered, and its beta header is `managed-agents-2026-04-01`.

| Platform | Status | Restriction |
| --- | --- | --- |
| Claude API | Beta | None noted |
| Claude Platform on AWS | Beta | None noted |
| Claude Models on Google Cloud (Anthropic managed) | Beta | None noted |
| Amazon Bedrock | Beta | `coordinator` type only |

Treat Claude Platform on AWS and Amazon Bedrock as separate platforms. The restriction applies to Amazon Bedrock, where the agent's `multiagent` block can't use the `multiagent_20261001` type and advisor models (models consulted for guidance mid-turn) are unavailable.

## Data retention

ZDR (zero data retention) doesn't cover this feature, except for self-hosted Managed Agents under Legacy ZDR. Sessions keep state, and a transcript stays in place until you delete it.